The `cold-start-interview` skill of the Commercial Counsel plugin (`commercial-legal`, in Anthropic's anthropics/claude-for-legal) tailors its escalation questions to the user's practice setting. Midsize and large firms are asked about their approval chain, billing thresholds and who signs off above the user. In-house teams are asked about their escalation matrix, who the GC/CLO (general counsel or chief legal officer) is, and when something goes to the business. Legal aid offices and clinics get supervision questions: who supervises, and when a matter goes up to the supervising attorney. Government lawyers are asked about the approval chain inside the agency or office.